# Data Inventory: What You Hold and What Is Still Missing

Before changing anything to reduce Claude API spend, a project needs a baseline cost per completed task. The right baseline is the honest number that is cheapest to obtain, so the work starts with an inventory of existing data.

| What the project holds | What it provides | What must be added | Cost |
|---|---|---|---|
| Usage and cost reports | Dollars spent | Number of tasks, from the developer or application logs | Free |
| Logged `usage` objects | Token counts | Grouping by task, plus rates from the pricing page | Free |
| An eval or real requests to replay, but no history | A baseline run | Approval of the expected cost | Paid |
| Code and a Console bill figure | An approximation | A label saying it is an estimate | No API spend |

The rows follow the order of preference. History comes first because it is free, a paid run comes second, and the estimate is the fallback when the developer declines that spend.

Each free row has a gap that is easy to overlook. The reports give the numerator only, so a dollar total cannot become cost per task until someone supplies the task count.

Logged `usage` objects must be summed per task, not per request, since one task may span several requests. The sum also keeps four counts apart, each priced at its own rate: regular input, cache writes, cache reads, and output. Cache reads need particular care. They cost a fraction of base input, and that fraction differs by model, so a figure copied from another model's calculation may be wrong. The pricing page gives the value for the model in use.